**Logging and diffing every payload is tedious. Could Anthropic's side do the prompt-cache comparison for me?**

It can, through cache diagnostics, an opt-in Claude API feature that compares consecutive requests on the server, so you don't log payloads at all. It isn't offered on every platform, so confirm that yours has it. To opt in, send a `diagnostics` object on every request, without skipping any. The first request passes `null`:

```json
"diagnostics": {"previous_message_id": null}
```

Each later request passes the `id` of the response that came just before it:

```json
"diagnostics": {"previous_message_id": "<id of the previous response>"}
```

If a request omits the object, the following one typically reports `previous_message_not_found`, meaning no comparison happened.